**Is there a separate `/update` route for a memory store, the way there's `/archive`?**

There isn't a suffix for it. Claude Managed Agents uses one path for both looking up and changing a memory store, and the HTTP method picks the operation:

```http
GET /v1/memory_stores/{memory_store_id}
POST /v1/memory_stores/{memory_store_id}
```

`GET` is GetMemoryStore, which returns the details of that store. `POST` is UpdateMemoryStore, which changes the store. These two calls concern the store itself, the workspace-scoped container that persists across sessions. The text documents inside it have their own routes under `/v1/memory_stores/{memory_store_id}/memories`. Send the beta header `agent-memory-2026-07-22` on both requests; pairing it with `managed-agents-2026-04-01` returns a 400.